# Help desk thread: "The connector works, so is my new install done?"

**Question from Ilse.** We have had an MCP tunnel in Claude Enterprise for a while. Today I deployed another install of that same tunnel on a Linux VM with Docker Compose. A colleague used the connector in claude.ai and got an answer. Can I close the ticket?

**Reply.** Not on that evidence. For another install of an existing tunnel, the proof has to show up in the new install's own `mcp-proxy` log. (`mcp-proxy` is the proxy service in the tunnel stack.) Your colleague's answer doesn't tell you which install handled the request.

Ask your colleague, who is already signed in to the connector, to have Claude use one of its tools again. Then run the following on the new VM within 2 minutes of that call:

```bash
docker compose logs --since 2m mcp-proxy | grep "request completed"
```

`request completed` is the message that the proxy writes for a finished request. Keep repeating the test until the log on this VM shows that message with status `200` or `202`.

**Follow-up from Ilse.** The third attempt produced a line with `202`. I expected `200`. Is that a partial failure?

**Reply.** No, `202` is a pass just as `200` is. Confirm two details on the line before closing. Its `request_host` should be the connector's hostname, and the line should date from the time of your colleague's request. If both hold, the new install is verified.